**Two sessions claimed by the same self-hosted Claude Managed Agents worker seem to use the same folder. How do I keep them apart?**

You're running sessions in process, one of the two places a self-hosted session (beta) can run. In that mode, whichever worker claims a session also executes its tool calls, and it does so in one shared working directory.

The alternative is sandbox per session: a poller launches a fresh sandbox for every session it claims. That's the mode to choose for stronger isolation, such as a fresh filesystem for each session, resource limits, or per-session network controls. Both the `ant` CLI worker and the Python, TypeScript, and Go SDK workers support it, and there is a Helm chart for running it on Kubernetes.